**Glossary: five terms behind a first request to Claude Platform on AWS**

Claude Platform on AWS is the Anthropic-operated Claude platform, accessed through an AWS account. These terms come up during setup.

**SigV4.** Short for AWS Signature Version 4, the request signing used with AWS IAM. It is the primary way to authenticate.

**API key.** The second way to authenticate. Requests made with a key and requests signed with SigV4 go to the same base URL and have the same format.

**Default credential provider chain.** The set of AWS credential sources that matters for SigV4, which needs AWS credentials configured by a method the SDK supports. The chain includes:

- the variables `AWS_ACCESS_KEY_ID`, `AWS_SECRET_ACCESS_KEY` and `AWS_SESSION_TOKEN`
- the shared credentials file, `~/.aws/credentials`
- the shared config file, `~/.aws/config`, including SSO and `credential_process`
- web identity through `AWS_WEB_IDENTITY_TOKEN_FILE` and `AWS_ROLE_ARN`, for IRSA and GitHub Actions
- ECS container credentials
- the EC2 instance metadata service (IMDS)

**Outbound web identity federation.** An AWS STS capability that is off by default on every AWS account. The Claude Platform on AWS gateway depends on it: the gateway calls `sts:GetWebIdentityToken` on the server side, mints a JWT, and forwards that token to Anthropic.

**Workspace.** A resource identified by a `wrkspc_` ID and tied to exactly one AWS region. Every AWS commercial region is supported. SDK clients read the ID and the region on their own when two environment variables are set:

```bash
export ANTHROPIC_AWS_WORKSPACE_ID='wrkspc_01AbCdEf23GhIj'
export AWS_REGION='us-west-2'
```

Both values above are examples. Replace them with the real workspace ID and the region that workspace is bound to.